`created_by` is the field of a `BetaOrganizationInvite` that records who sent the invite: a User, a service account, an API key or Anthropic. It is null if the sender isn't recorded. The object comes back from the Claude API's beta Create Invite endpoint, `POST /v1/organizations/invites`. A User has `type: "user_actor"` and a `user_id`, while an API key has `type: "api_actor"` and an `api_key_id`. Actor objects for service accounts, Admin API keys and Anthropic exist as well.

```json
"created_by": {
  "type": "user_actor",
  "user_id": "user_01WxYzAbCdEfGhJkMnPqRsTu"
}
```